The scheduling backend for a regional ferry operator is a Maven build, and its maintainer has been asked to add an AI agent that drafts timetable-change notices. She opens `pom.xml` and does not know which library to pull in or how its name is spelled.

Claude Managed Agents, reached in Java through the `client.beta()` namespace, has its bindings in the Anthropic Java SDK. In Maven that SDK is identified by the groupId `com.anthropic` and the artifactId `anthropic-java`. Anthropic's Managed Agents setup example for Java uses version `3.24.0`:

```xml
<dependency>
    <groupId>com.anthropic</groupId>
    <artifactId>anthropic-java</artifactId>
    <version>3.24.0</version>
</dependency>
```

With this block in the POM, the ferry project can use calls such as `client.beta().agents().create`, `client.beta().sessions().create` and `client.beta().environments().create`.